`ANSWER-KEY.md` and `example-run/` are the reference materials opened once the support-desk run in anthropics/single-agent-loop-kit has finished. The user checks the verdicts from Claude Code's audit against the answer key. The `example-run/` folder holds the plan, results and traces from one real run of the runbook's prompt, for comparison with the user's own. Inside it, `example-run/as-tool/` records a second run, where the one change was the `diagnostics` subagent called as a tool.